A conference-badge startup's vendor announces a new address for its attendee MCP server. The developer also wants to rename the stored login from "Test" to something clearer, and hopes one edit will cover both.

Only the rename is an edit. The login is a `wag` credential, a workload authorization grant in Claude Managed Agents (beta, available by request). Its `display_name` and `metadata` can be updated, but nothing inside `auth` can, and `mcp_server_url` lives there. A new address means replacing the credential:

1. Record the credential's current values.
2. Archive or delete it.
3. Create a new `wag` credential with the new URL, matching the URL declared on the agent.

Skipping the first step loses information, because an archived `wag` credential has no value for `scope`, `aud_tenant` or `issuer`.